**Which Bedrock calls can be attributed to an end customer**

A streamed response from Claude on Amazon Bedrock can be attributed to an end customer, as a non-streamed one can. The request may use `Converse`, `InvokeModel`, or the Messages API, and in each case it can carry a user profile ID on Claude on Amazon Bedrock (`bedrock-runtime`). The other Bedrock offering, Claude in Amazon Bedrock (`bedrock-mantle`), works with user profiles too.